An architecture firm's tool reads floor-plan images with tiny dimension labels, along with long written specifications. After moving from Claude Sonnet 4.6 to Claude Sonnet 5, the developer sees the usage dashboard jump even though the specification text hasn't changed, and suspects a bug.

The tokenizer explains it. A tokenizer splits text into the units that usage is counted in, and Claude Sonnet 5 has a new one that yields about 30% more tokens for the same text than Claude Sonnet 4.6 does. Token estimates and limits carried over from Claude Sonnet 4.6 need to be recalculated for Claude Sonnet 5.

For the floor plans, Claude Sonnet 5 offers high-resolution vision at 2576px, which is relevant to drawings with fine detail. It also has a 1M context window and 128K max output, leaving space for lengthy specifications under the higher counts.